**`evaluated_permission` on tool call events**

`evaluated_permission` (Java and PHP: `evaluatedPermission`; C# and Go: `EvaluatedPermission`) is the value to check when a Claude Managed Agents (beta) session emits `agent.custom_tool_use`, `agent.tool_use` or `agent.mcp_tool_use`. Such a call can pause the session, either because it targets a custom tool or because a permission policy requires confirmation. A value of `ask` means you send a `user.tool_confirmation` event. For a custom tool, once the call is allowed, you execute it and reply with `user.custom_tool_result`. The session carries on when no blocking call is left unresolved.